**From startup to shutdown for a Zoom meeting bot on Linux**

A bot that joins a Zoom meeting and stays until the end prepares in four stages: it reads its configuration, initializes the Meeting SDK, authenticates with a JWT, and asks the REST API for meeting details and an OBF token, which lets it join on behalf of a user. It then joins with retries, leaves raw recording, subscription and reconnection to SDK callbacks, runs an event loop and cleans up. This eight-step sequence is the C++ `main()` in the Meeting SDK Bot (Linux) guide of the partner-built Zoom plugin in anthropics/knowledge-work-plugins.

```cpp
// 6. SDK callbacks handle: StartRawRecording, subscribe, reconnection

// 7. Keep running until meeting ends
bot.runEventLoop();

// 8. Cleanup
bot.cleanup();
CleanUPSDK();
```